"We don't guess" was how one AI lead characterized his team's way of assigning tasks to Claude models in a planning system. Measurements decide the matter: Haiku gets any task on which it equals Sonnet, and Opus is allowed more room whenever the evaluation harness reports better plan quality as a result. The speaker was David Loker, VP of AI at CodeRabbit, and Anthropic published his remarks on May 27, 2026.